The `comments` skill, part of the regulatory-legal plugin in Anthropic's claude-for-legal repository, defines two deadline reminders for regulatory comment periods. One goes out 14 days before the deadline if the decision on whether to file is still "undecided." A second follows 3 days before the deadline if the item remains undecided, and this one carries elevated urgency. Both reminders are conditional on the undecided status.